An R&D manager at a small biotech firm has a team that works on cell biology and immunology. He has seen general research tools that are thin in his field, and he wants numbers on life sciences coverage before he asks anyone to set up a new tool in Claude.

The Scholar Gateway connector by Wiley suits this team. Its datasets cover key STEM subjects, and life sciences make up a substantial part: Scholar Gateway has over 300 Life Sciences journals, which together cover over 900,000 research articles. Those sit within a total of more than 3 million journal articles. Once the connector is added to Claude and the Wiley subscription allows AI access, Claude can draw on relevant snippets from these papers. While Scholar Gateway is in beta, all of this content comes from Wiley.